An engineer on a weather-data product sketches a home-made job system: a table of pending agent tasks, a script that picks one up, and glue code that runs the agent's commands on the data server and returns the output.

Claude Managed Agents already has this design in its beta self-hosted sandboxes. An environment of type `self_hosted` behaves as a work queue, and you serve it with an environment worker, a process running on your infrastructure. The flow goes like this:

1. You create a session targeting the environment, and Anthropic adds it to the queue as a work item.
2. The worker claims the item, then downloads the agent's skills and the session's memory stores.
3. Claude, running on Anthropic's side, requests tool calls. The worker executes each one locally and posts the result back.

The engineer runs a worker on the data server and drops the pending-tasks table.